Months rather than a year was the time it took one company to bring API coverage to 80 to 90% across products that are decades old. The company is Salesforce, and the result is reported in a claude.com conversation with its President and CTO, Muralidhar Krishnaprasad, and its Distinguished Architect, Richard Pack. Their conversation is an episode of Office Hours with Boris Cherny, hosted by the creator of Claude Code.